**Does a CLI sign-in cover every deployment?**

It covers the Claude API, where signing in interactively with the CLI provides an access token, one of several possible credentials. A deployment on a cloud platform authenticates with that platform's own credentials instead. Before continuing paused turns there, learn the cloud-specific rules, since some of them guard against losing a token or paying more. These points apply to Resumable Messages, the beta feature for finishing a long response in later requests, even when the SDK does the resuming.